Lucía is a creative director holding a one-page campaign brief. She needs a video, still images and audio from it, and she would like to change existing footage by describing the edit in ordinary words.

Runway handles all three media. Anthropic's November 4, 2026 announcement added it to Claude Marketplace, where teams find partner tools and services to help them get more from Claude, in the group of tools for marketing and creative work. Anthropic describes Runway as a product that generates and edits video, images and audio.

Two uses that Anthropic names match Lucía's needs. Runway helps creative and marketing teams turn a brief into finished assets, and it helps them edit footage with natural language. She can look up Runway on Claude Marketplace and request to buy from its listing.